**`promptCacheTtl` seems to be ignored**

*Set `"promptCacheTtl": "1h"` in Claude Code. Something may be overriding it. What wins?*

Four controls decide the prompt cache lifetime of Claude Code's main conversation. From strongest to weakest:

1. `FORCE_PROMPT_CACHING_5M`, which beats everything else
2. `CLAUDE_CODE_PROMPT_CACHE_TTL`
3. the `promptCacheTtl` settings key
4. `ENABLE_PROMPT_CACHING_1H`

Check the first two, because either one outranks your setting for that session. `ENABLE_PROMPT_CACHING_1H` can't be the cause, since it ranks below the key: with `"promptCacheTtl": "5m"` in place, the main conversation stays on five minutes even if `ENABLE_PROMPT_CACHING_1H` is present. Confirm your version as well, because `promptCacheTtl` needs Claude Code v2.1.242 or later.